Here is a puzzle from a bilingual Arabic and English customer portal team: resaving Claude's existing Slack guidance unchanged works, but correcting one typo in it returns `400`. The text contains invisible marks that set writing direction.

Update Bundle in the Claude Tag API (beta, Claude Enterprise organizations only) checks a Bundle's `instructions` for hidden characters, such as control characters, directional formatting characters, or runs of invisible characters. It also refuses text that isn't empty but has no visible character, such as only white space. Both checks are skipped when the text is identical to the stored instructions, which explains the clean resave. The typo fix makes the text different, so the checks run.

The team should strip the directional formatting characters before sending. Tabs, line feeds, and carriage returns don't count as hidden and can stay.